**Annotated Python: helpers for a flagged message with no text**

These two Python functions work on data that a reviewer already has as dictionaries: the response to a Safety Cases API message read (a request to read a flagged message) and a Safety Case file.

```python
REASONS = {
    "not_captured": "No copy was stored.",
    "stored_copy_unavailable": "Anthropic can't return the stored copy.",
}

def explain_missing_text(read_response):
    details = read_response["details"]
    if details["content"] is not None:
        return None
    reason = details["content_unavailable_reason"]["type"]
    return REASONS.get(reason, reason)

def transcript_locations(safety_case_file):
    return [t["object_key"] for t in safety_case_file.get("transcripts", [])]
```

`explain_missing_text` tests `details.content` first, because that field is `null` when Anthropic can't return the message's text. The function never touches `details.model`, which can be `null` in the same response. The two entries in `REASONS` are the values of `details.content_unavailable_reason.type`. When the function returns a reason, the reviewer investigates the message in the team's own logs, where message IDs are recorded.

`transcript_locations` serves the fallback for a message that the API still won't return. If the workspace has a Case bucket, the message's Transcript may be there, and the Safety Case file records the location in `transcripts[].object_key`. With no Transcript to read, the reviewer's remaining material is again the team's logs.

Neither path changes the schedule. The response to the Safety Case is due within its 7 days, so a review tool built on these helpers should show that window next to whatever evidence it found.